"OK to kick off the tests?" was the whole message a developer sent about a crossword app's Claude-powered hint generator. Her lead had no way to judge what she would be agreeing to.

Before the first paid full pass of an eval on a Claude API app, one line states the scope, and the run proceeds once the answer is yes:

```
N cases × R reps on <model>, ~Z minutes
```

N is the number of test cases and R is how many times each case is repeated. Z is the wall-clock time of the pilot, a trial run on M cases, scaled by N/M. It is a measured value and never an intuition.

The developer fills in her own counts, the model under test and the scaled minutes. Should the lead ask about cost or set a budget, the one-liner gives way to a full estimate built from the pilot's recorded `usage`.